**How a saved password in Claude is stored, from saving to deletion**

Saved logins let Claude sign in to a website for you when it uses its browser. The feature is in beta and is rolling out gradually on Pro, Max, and Ultra plans in the US. Each login has one of two permission modes: "Ask every time," the default, where you approve each sign-in with a passkey, or "Always allow," where Claude can sign in without asking.

*Encryption.* Every saved password is encrypted at rest with AES-256-GCM under a per-login key that Anthropic holds. "Ask every time" adds a second lock. The password is also encrypted with AES-256-GCM using a key that your passkey unlocks, and Anthropic doesn't hold that key.

*Expiry.* A saved password lasts 90 days from the last time you saved it, whichever mode it uses. Once it expires, the password can't be used, and Anthropic deletes it from its database. The site and the username don't expire automatically. They remain in your list until you remove the login yourself.

*Removal.* Removing a login deletes all three parts, the password, the site, and the username, and it can't be undone. It doesn't sign Claude out of sites where it is already signed in.

*Backups.* Anthropic backs up the database that holds saved logins so the data can be recovered after an outage. A password that was removed, replaced, or expired can therefore remain in those encrypted backups for up to about three weeks.